**Q: We'd love to prompt for a username the moment someone connects to our MCP server, or maybe when they list tools. Can multi round-trip requests do that?**

Neither is allowed. The Model Context Protocol proposal SEP-2322 (created 2026-02-03) forbids an `InputRequiredResult`, the reply that asks the client for input, on these requests as of its writing: `PingRequest`, `InitializeRequest`, `CompleteRequest`, `SetLevelRequest`, `ListPromptsRequest`, `ListResourcesRequest`, `ListResourceTemplatesRequest`, `SubscribeRequest`, `UnsubscribeRequest`, `ListToolsRequest`, `GetTaskRequest`, `ListTasksRequest`, `CancelTaskRequest` and `TaskInputResponseRequest`. Your two ideas correspond to `InitializeRequest` and `ListToolsRequest`. You can ask for the username during a `CallToolRequest`, `GetPromptRequest`, `ReadResourceRequest` or `GetTaskPayloadRequest` instead, which are the only four permitted. Check the current MCP specification for changes made after the SEP became Final.